**Q: I figured I could pull a whole Managed Agents memory store from Bedrock, text included, in one big list response. I only get 20 items back. Bug?**

That is expected behavior. In the beta Managed Agents memory store API on Amazon Bedrock, list operations called with `view=full` return at most 20 items per page. The `view` query parameter controls whether each `memory` or `memory_version` in the response carries its `content`, and `full` is the setting that includes it. A store with more than 20 memories therefore spans several pages when listed this way.

List operations default to `view=basic`, which omits the text. If your goal is to spot changes, `basic` may be enough, because every memory object still has `content_size_bytes` and `content_sha256` set.